Family historians paste whole boxes of transcribed letters into a genealogy app and ask for a timeline. The app was built on Claude Opus 4.1 and treats any ending it doesn't recognize as a finished answer. Its developer is readying it for Claude Fable 5.2.

A stop reason tells the application why a response ended. Code coming from Claude Opus 4.1 or earlier has to handle two of them when it migrates: `refusal` and `model_context_window_exceeded`. The app should give each its own branch instead of saving the result as a complete timeline. For example, it might tell the user that the request was declined in the first case and ask for fewer letters in the second.

The instructions also deserve attention. Prompts carried over from Claude Opus 4.1 or earlier should be reviewed against Anthropic's prompting best practices.